Months ago a library system's administrator added ten add-on packages from one repository ZIP. The repository now has newer editions of nine and has dropped the tenth, which the cataloguers still rely on.

In Claude for Government, that ZIP is a marketplace archive, a file holding several plugins, and its plugins are refreshed together. The administrator opens the **Plugins** card under **Settings > Config**, clicks **Add plugins**, and uploads the new version of the archive with the same **Tag** as before. The preview fills in the **Tag** from the marketplace's name.

The tenth plugin needs attention at this point. Plugins under that tag that the new archive lacks are removed unless the administrator chooses in the preview to keep them. To protect the cataloguers' plugin, the administrator makes that choice in the preview.